Yusuf updated how a merchant agent for a print shop handles a request, and a test that used to pass now fails. He is unsure whether to revert his edit or rewrite the test. According to the commerce-evals skill, part of the commerce-builder Claude Code plugin in anthropics/commerce-agents, an eval case that fails after a change means one of two things. Either the change broke the behavior, or the case encoded a stale behavior.

The skill's direction is to fix whichever it is and to say which in the commit. If Yusuf's edit broke something the agent should still do, he repairs the agent. If the case was pinning a behavior that is out of date, he updates the case. In both situations his commit message states which of the two he found.